**The chart rejects half of an address list**

A satellite-imagery vendor listed its cluster's internal ranges, in both IP versions, for the component that handles outbound traffic from agent sandboxes. On upgrading self-hosted Claude Managed Agents from 0.17.0, the Kubernetes chart refuses the values.

The component is the egress gateway, and the list is `egress.gateway.internalCIDRs`. For upgrades from 0.17.0 or earlier, the chart refuses IPv6 entries in that list, so delete each one.

Removing the entries is followed by a connectivity check. Confirm that the egress gateway can reach these three destinations without relying on that list:

- the Kubernetes API
- DNS
- the Claude Managed Agents server

Deployments on Kubernetes that set `egress.gateway.internalCIDRs` should run this check as part of the upgrade.